The advisor tool's data handling status is "eligible" for zero data retention. In this beta Claude Platform feature, the output of the advisor (the model guiding the executor model) comes back in the API response, and nothing is stored server-side afterward. Eligibility has a restriction: Covered Models, such as Claude Opus 5.6, require 30-day data retention, whether or not they are only advising. An organization avoids that period only if it qualifies to use Covered Models with zero data retention.